# Decision guide: where to make the fix when a Zoom Video SDK project fails on Linux

"Common Build Errors" is the Zoom Video SDK for Linux troubleshooting page in the Zoom plugin, a partner-built Claude plugin published in Anthropic's knowledge-work-plugins GitHub repository. It deals with CMake, linker, header include, runtime and compiler errors. The questions below match four of its errors to the place where the repair belongs.

**Does the build say "CMake version too old"?** Change the machine. Import Kitware's key into `/etc/apt/trusted.gpg.d/kitware.gpg`, add Kitware's APT repository, update, and install the latest CMake.

```bash
wget -O - https://apt.kitware.com/keys/kitware-archive-latest.asc | gpg --dearmor - | sudo tee /etc/apt/trusted.gpg.d/kitware.gpg
sudo apt-add-repository 'deb https://apt.kitware.com/ubuntu/ focal main'
sudo apt update
sudo apt install -y cmake
```

**Is the linker missing Qt symbols?** Change the CMake link list so that the Qt5 libraries sit alongside `videosdk`.

```cmake
target_link_libraries(${PROJECT_NAME}
    videosdk
    Qt5Core Qt5Gui Qt5Network Qt5Qml Qt5Quick
)
```

**Does running the program give `libvideosdk.so: cannot open shared object file`?** Either of two places works. In the shell, append the SDK library folder to the loader's search variable:

```bash
export LD_LIBRARY_PATH=$LD_LIBRARY_PATH:/path/to/lib/zoom_video_sdk
```

Alternatively, set RPATH, a library search path stored in the built program, from CMake:

```cmake
set_target_properties(${PROJECT_NAME} PROPERTIES
    BUILD_RPATH "${CMAKE_SOURCE_DIR}/lib/zoom_video_sdk"
    INSTALL_RPATH "${CMAKE_SOURCE_DIR}/lib/zoom_video_sdk"
)
```

**Is the message "pure virtual method called"?** Change the application code. The page traces this error to `IZoomVideoSDKDelegate` methods that were left without an implementation. Every delegate method needs one, even when it is only an empty stub.